A data science lead named Amara is tired of helping each analyst set up personal Google Cloud credentials just to run Claude Code in the terminal. She wants them to use their work sign-in.

Her organization manages Claude Code from the Enterprise Admin Console and uses in-app Workforce Identity sign-in with the `broker` flow, the operating system's Microsoft Entra sign-in, which Claude Code can't use. An administrator can turn on **Allow Claude Code to sign in with the browser instead of the Entra broker**. In Claude Code 2.1.345 or later, each prompt is then refused until the analyst signs in with `/login`, and the analyst's own credentials no longer sign model requests. In-app Entra ID sign-in follows the same rule. There is one exception to check: a computer whose managed settings set a cloud credential keeps that credential.